**How one role permission appears in the Claude Compliance API**

A permission with the action `claude_code` and the resource type `organization` is the sample that the Claude Compliance API reference uses to show what a role grants. Those two values sit in the fields `action` and `resource_type`, alongside a third field called `resource_id`.

```json
{
  "action": "claude_code",
  "resource_id": "a1b2c3d4-e5f6-4789-a012-3456789abcde",
  "resource_type": "organization"
}
```

This object is the entry inside `data` in the example response for List Compliance Role Permissions.